**Someone removed a document from one of our Claude projects. Which compliance activity shows that?**

Look for `claude_project_document_deleted` in the Claude Compliance API activity feed. It records that a document was deleted from a Claude project.

```
GET /v1/compliance/activities?activity_types[]=claude_project_document_deleted
```

The record includes `claude_project_document_id`, the tagged ID of the deleted document (like "claude_proj_doc_01HX..."), and `claude_project_id`, the tagged ID of the project it was deleted from (like "claude_proj_01HX..."). An `actor` field comes with it as well.

Expect IDs only: this activity's `filename` field is deprecated and no longer populated, and the name can't be looked up once the document is deleted.